The synthesize-research skill in Anthropic's product-management plugin accepts research in any combination of forms. Users can paste text such as interview notes, transcripts, survey responses and feedback, or upload files. Four further inputs are available only if the corresponding tool is connected: a knowledge base (research documents, interview notes, survey results), a user feedback tool (support tickets, feature requests, bug reports), product analytics (usage data, funnel metrics, behavioral data) and meeting transcription (interview recordings, meeting summaries, discussion notes).